**Q: If the agent in the Sentry autofix quickstart can push to GitHub and query Sentry, then code in its sandbox must be able to read those tokens. Correct?**

That's mistaken. The Sentry autofix quickstart in anthropics/claude-quickstarts keeps credentials outside the Claude Managed Agents sandbox. A git proxy injects the GitHub token, and the MCP proxy injects the tokens for the Sentry MCP server, through which the agent reads issues. Code running in the session can use both kinds of credential but can read neither.

This is one of four bounds on injected instructions. They are needed because the agent's shell has no per-command approval and the sandbox reads error text that anyone who can send your service a request can write.